Claude may be able to list Teams chats (`teams_list_chats`) and read their messages (`read_resource`) through Claude Desktop's local Microsoft 365 connector while every Teams message search fails with an error and an admin consent link. Listing and reading chats work with `Chat.Read`, but search needs more, even when the target is a 1:1 or group chat. The missing permission is `ChannelMessage.Read.All`, an optional scope outside the standard read set that needs tenant-admin consent. Once granted, it also allows listing a channel's messages.